**Cutover checklist: an on-premise Kubernetes service leaves its Claude API key**

This checklist switches a running service from `ANTHROPIC_API_KEY` to Workload Identity Federation, where the Anthropic SDK trades an identity-provider JWT for a short-lived access token. Followed in order, it needs no downtime.

1. **Pick the token.** On-premise and self-managed Kubernetes clusters use projected service-account tokens. The options differ elsewhere: AWS offers EKS projected service-account tokens or STS web identity tokens, and Microsoft Entra ID offers Entra Workload ID on AKS or Managed Identity through IMDS.
2. **Build federation beside the key.** Create the issuer, service account and federation rule, inject the federation environment variables, and point `ANTHROPIC_IDENTITY_TOKEN_FILE` at the projected token. Confirm that the rule matches the workload's token. `ANTHROPIC_API_KEY` stays where it is during this step.
3. **Take the first reading.** From inside the workload, run `ant auth status`, or inspect the SDK debug logs. Expect the API key to win, because it outranks the federation tiers.
4. **Remove the variable.** Unset `ANTHROPIC_API_KEY` in every place that injects it: CI secrets, the container environment and shell profiles.
5. **Take the second reading.** Run `ant auth status` again and confirm that the federation source is now the winner.
6. **Delete the key.** Only when the service is running on the federated token, delete the key on the Claude Console's API keys page (`platform.claude.com/keys/api-keys`). This is the final step.

After cutover, the application needs no code to follow token rotation. The SDK reads the identity token file again on each exchange, so it picks up a rotated projected token automatically. Kubernetes service-account tokens rotate well before their `exp`.